`client.organization.invites.list` in the Python SDK calls the Admin API's `GET /v1/organizations/invites`. For a Claude Enterprise organization it yields invites in the `pending`, `accepted` and `expired` states, with the most recent at the top. The key needs `read:members`.

```python
import anthropic

client = anthropic.Anthropic()

invites = client.organization.invites.list(limit=20)

for invite in invites:
    print(f"{invite.id}: {invite.email} ({invite.status})")
```

The endpoint filters by state through `statuses[]`, which is passed once per wanted state, as in `statuses[]=pending`.